**Self-hosted runner log warning for undeleted files**

The self-hosted runner's log gained a new warning in Claude Code 2.1.359, released January 5, 2027. It concerns files belonging to a session that the runner meant to delete but that may still be on disk. The warning names those files. It says that they may remain, which is different from confirming that they do.